**Q: I'm curious how drugs given in a hospital outpatient stay get picked up by the procedure-coding skill in anthropics/healthcare. Where does it have Claude look?**

According to Anthropic's procedure-coding skill, certain injectable drugs given during a hospital outpatient encounter carry their own pass-through code, which is a HCPCS Level II C-code (the letter C plus four digits). The skill says "certain" drugs, so this is not stated for every injectable. To find them, it tells Claude to scan the medication-administration record or the nursing notes for IV-push or infusion drugs given during the stay, then match them by drug name.